Adaptive thinking is the thinking mode in which the model itself determines when to think and how much. On Claude Fable 5.2 and Claude Mythos 5.2 it is always on, as it was on Claude Fable 5.1. A Messages API request to either 5.2 model gets a 400 error if it carries one of these two settings:

```text
thinking: {type: "disabled"}
thinking: {type: "enabled", budget_tokens: N}
```

The first tries to turn thinking off, and the second is manual extended thinking.